The stress-test prompt of Anthropic's Claude Code Migration Kit, `prompts/03-stress-test.md`, applies only to structure-preserving migrations, meaning ports that keep the same architecture and data structures in a new language. Its central exercise is a bakeoff that compares a rulebook-following translation with a native-style one. In a redesign, that bakeoff would measure the redesign instead of the rules, so the prompt is not valid there. It points readers to the README heading "If you're redesigning".